Turning an html-plan page into a single file means embedding the runtime and any local images inside it; the result is saved as `plan.packed.html`. The html-plan plugin (anthropics/claude-plugins-community on GitHub) needs only `node` for this step. The full command form, with its optional flags in brackets, is:

```
node runtime/pack.mjs plan.html [--root <repo>]… [-o out.html] [--lint-only] [--artifact] [--quiet]
```

The script doing the work is `runtime/pack.mjs`.